The infrastructure team behind a recipe-planning app built on Claude Platform provisions everything from scripts. Its runbook has one manual stretch left: after a script creates an AWS KMS key, someone opens the Claude Console, pastes the key's ARN and links the key to a workspace by hand.

That stretch is the setup of a customer-managed encryption key (CMEK), which puts Claude data under a key held in your own cloud account. On Claude Platform, adding and attaching the key can be scripted with the Admin API instead of clicked through in the Console. The AWS half is scriptable as well:

```bash
aws kms create-key \
  --region <REGION> \
  --description "Anthropic CMEK" \
  --key-usage ENCRYPT_DECRYPT \
  --policy file://key-policy.json
```

Here `key-policy.json` is the key policy that grants Anthropic's IAM role access. The output field `KeyMetadata.Arn` holds the ARN needed to add the key in Claude.